Hannah, an IT administrator, has a Java script that prints her organization's access roles and workspaces for a quarterly review. After she upgrades the Anthropic Java SDK, she learns that the field she prints for each role is deprecated, and she wants to know what to use instead.

The change dates from version 2.69.0 of the Anthropic Java SDK, released on 2026-10-07. It added `display_name` to RBAC (role-based access control) roles and deprecated `name`, so her script should read `display_name`. For the workspace half of the review, the same version added the `include_default` parameter to list workspaces.

Her developer colleagues got two additions in 2.69.0 as well: `url_sources` in the `web_fetch` tool config for Managed Agents, and typed tool calls for the computer and browser toolsets.